**When the default workspace matters to an organization-level Terraform token**

Even an organization-level credential can depend on the default workspace. With the Anthropic Terraform provider, this arises for organization webhooks managed through federation: the token's workspace has to be the organization's default one, and `workspace_id` in the provider block can't pin it. The credential in question is a federation token limited to the `org:admin` scope. Its login counterpart, also holding only `org:admin`, isn't attached to any workspace.